`allowMachLookup` is a macOS-only key of `SandboxNetworkConfig`, the network configuration for the command sandbox in the Python Agent SDK. It takes a `list[str]` of XPC/Mach service names that the sandbox should allow, and it defaults to `[]`. Entries support a trailing wildcard, meaning a wildcard placed at the end of the service name. The setting belongs under the `network` key of `SandboxSettings`.

```python
sandbox_settings = {
    "enabled": True,
    "network": {"allowMachLookup": []},  # XPC/Mach service names go here
}
```